`slack_search_public` and `slack_search_public_and_private` are two search tools described by the slack-search skill, part of the partner-built Slack plugin in the GitHub repository anthropics/knowledge-work-plugins. They differ in reach and in consent. The first covers public channels only and does not require user consent. The second covers all channels, including private channels, direct messages (DMs) and group DMs, and it does require user consent.